An advisor preparing for a review of a household's alternative investments is meant to receive a complete brief, even if it takes longer. For that reason, no data pull from a platform may be left unfinished when Claude's turn ends, and a failed pull is not repaired by sending the identical dispatch a second time. An `IDENTITY MISMATCH` result becomes a question for the advisor, and a liquid-book read held until the advisor names the book of record has not yet been dispatched, so neither counts as unfinished. These rules belong to alts-brief, a skill in Anthropic's Claude for Financial Advisors plugin.